**Q: I'm writing a loop over a session's threads using Managed Agents on Amazon Bedrock. How do I know when to stop? I was hoping to check for an empty string somewhere.**

Stop when the `next_page` field is missing. The List Session Threads response (`GET /anthropic/v1/sessions/{session_id}/threads`, beta Managed Agents API on Bedrock) includes `next_page` as an optional string, and the field is omitted when there are no more results. Test for its absence instead of comparing it with an empty string.

When present, the value is an opaque cursor matching the pattern `^page_[A-Za-z0-9_-]+$`, meaning `page_` followed by letters, digits, underscores or hyphens. Since it's opaque, treat it as a token to hand back unchanged in the `page` query parameter of your next request.